**Q: Looking through the Anthropic Python constructor for something like a workspace parameter. Where does the workspace go when my key covers more than one?**

It travels as an HTTP header. When an API key is not scoped to one workspace, give the workspace ID to the Anthropic Python SDK client through its `default_headers` argument, under the header name `anthropic-workspace-id`:

```python
import anthropic

client = anthropic.Anthropic(default_headers={"anthropic-workspace-id": "wrkspc_..."})
```

Replace `wrkspc_...` with your real workspace ID. The header is set once, when the client is created. Since this example passes no `api_key`, the credentials still come from the environment (`ANTHROPIC_API_KEY`, `ANTHROPIC_AUTH_TOKEN` or an `ant auth login` profile). The header is the setup for keys that lack a single-workspace scope.